**Briefing: Auto-Reconnection guidance in the Zoom plugin for Claude**

Anthropic's `anthropics/knowledge-work-plugins` repository on GitHub contains a partner-built Zoom plugin in the directory `partner-built/zoom-plugin`. Its README describes it as "A Claude plugin for planning, building, and debugging Zoom integrations." According to the README, the plugin helps a developer choose the right Zoom surface, shape an implementation, debug failures, and reach the right Zoom references without first reading the whole documentation tree.

The plugin's skills live under its `skills/` directory, and one of them is named `cobrowse-sdk`. Among that skill's examples is a short page titled Auto-Reconnection, found at this path:

`partner-built/zoom-plugin/skills/cobrowse-sdk/examples/auto-reconnection.md`

The page gives one instruction: "Implement reconnection handlers for transient network interruptions and refresh scenarios." A reconnection handler is code that deals with re-establishing a connection after it has been lost. The instruction names two situations that such handlers should cover. The first is a transient network interruption, meaning a temporary break in connectivity. The second is a refresh scenario.

Auto-Reconnection is a pointer page and contains no sample code. After its instruction, it sends the reader to two other references, labelled "Get Started" and "Features (official)". A developer who opens the example therefore learns which two cases to handle and where to read next, and has to look beyond the page for the implementation itself.